**Q: Fresh install of the Telegram plugin for Claude Code, and I can't find any `access.json`. I'm guessing that's normal and nothing is broken?**

That's right. The Telegram plugin in Anthropic's claude-plugins-official repository keeps two files in its state directory, which defaults to `~/.claude/channels/telegram`. The `.env` file holds `TELEGRAM_BOT_TOKEN`, and `access.json` holds the access policy.

The `/telegram:configure` skill treats a missing `access.json` as meaning the defaults apply: `dmPolicy: "pairing"` and an empty allowlist. Under pairing, someone who DMs the bot receives a code for you to approve. More generally, the skill reads a missing file as "not configured" and doesn't report it as an error, because the channels directory might not exist if the server hasn't run yet.